**If I evaluate several PRs from the same repository with the claude-code-security-review evaluation tool, it shouldn't need a fresh clone each time, right?**

Right. The SAST (Static Application Security Testing) Evaluation Tool in anthropics/claude-code-security-review relies on git worktrees for efficient repository management. It clones the repository once to serve as a base, and then creates a lightweight worktree for each PR evaluation. The SAST audit runs inside the worktree specific to that pull request. Cleanup of the worktrees is handled automatically by the tool. Worktree support is also the reason the tool lists Git 2.20+ among its requirements.